**Troubleshooting: a budgeted Claude Managed Agents session stops responding to events**

These entries apply to Managed Agents sessions created with a session budget, a cap on list cost (the session's consumption priced at public list rates).

**Symptom: the session is `idle` and `user.message` returns a 400.**
Check the stop reason. With `stop_reason: budget_reached`, the session has paused at its cap. It then accepts only settle events, which resolve work already in progress: `user.tool_confirmation`, `user.tool_result`, `user.custom_tool_result` and `user.interrupt`. A `user.message` starts new work, so it is rejected, and the 400 names the accepted list. The session has not been terminated, and both its history and its sandbox are intact. Change or remove the budget and the paused work continues automatically.

**Symptom: a settle event was accepted but the agent did not continue.**
This is expected. No event of any type resumes a session paused at its budget. Only a budget change or removal does.

**Symptom: a `user.interrupt` succeeded but is missing from the event list.**
When all threads are paused at the cap, the platform accepts the interrupt and ignores it. It is not listed and it changes nothing.

**Symptom: the reported `list_cost` equals the cap, yet the session is still working.**
The reported figure is rounded to the nearest cent and can differ from the true amount by up to half a cent in either direction. Enforcement compares exact amounts. A true cost of $24.996 is reported as $25.00 while still sitting under a $25.00 cap. Detect the cap through `stop_reason: budget_reached` or the 400 on `user.message`, and do not infer it from the reported number.